**Cloud vendor profile: connection fields for the Vertex AI provider**

**Cloud vendor profile** is the **Credential kind** for a service-account key when Claude Desktop on 3P uses the Vertex AI provider (Google Cloud's Agent Platform). The administrator fills in three fields:

* **GCP project ID**, such as `your-gcp-project`
* **GCP region**, for example `us-east5`
* **GCP credentials file path**, such as `/path/to/sa-key.json`

**Vertex AI base URL** is optional. The Google OAuth client ID, client secret and scopes fields are hidden. The key is a long-lived secret that must be on each device, and it is not recommended for broad rollout.